**A sign-in provider that requires a client secret**

Members of Claude for Government are unable to connect to a Model Context Protocol (MCP) server whose sign-in provider insists on a client secret. Switching from one OAuth choice to the other does not help, because no secret is stored by either. This limit applies equally to a connector set to **OAuth (pre-registered app)** and to one set to **OAuth (members sign in)**.